**`httpx2.post` for a Linked billing unlink in Python**

`httpx2` comes with the Anthropic SDK, and its `post` function can send the request that unlinks a customer in Linked billing (Claude Platform OAuth, beta). The JSON body holds the stored connection ID, your app's client ID and a client assertion, which is a JWT read from the file that `CLIENT_ASSERTION_FILE` names.

```python
import os
from pathlib import Path

import httpx2

assertion_file = Path(os.environ["CLIENT_ASSERTION_FILE"])

response = httpx2.post(
    "https://auth.claude.com/v1/oauth/revoke",
    json={
        "connection_id": "ocon_01HV9Z",
        "client_id": "clid_01ABcDeFgHiJkLmNoPqRsTuV",
        "client_assertion_type": "urn:ietf:params:oauth:client-assertion-type:jwt-bearer",
        "client_assertion": assertion_file.read_text().strip(),
    },
    timeout=10,
)
if not response.is_success:
    raise RuntimeError(f"Revoke failed: {response.status_code} {response.text}")

print(response.json()["revoked_connection_ids"])
```